**Q: I assumed every Claude Desktop 3P configuration key could be set from the Enterprise Admin Console, but I can't find a way to set the organization name there. Am I missing a field?**

You aren't missing anything; that assumption doesn't hold. For Claude Desktop on third-party (3P), Anthropic fills in some configuration keys from your organization's settings, and the organization's name is one example. The Enterprise Admin Console can't set those keys. The fields in the **Desktop 3P** section of **Organization settings** on claude.ai each set one documented configuration key, but keys that Anthropic populates from the organization's settings fall outside what the console controls. They also aren't the console's only limit: there are other things it can't set.